A developer of a price-comparison agent has written a small script that probes, from each new pod, whether the cluster's control API or the cloud provider's metadata endpoint is exposed. She wonders whether the platform does anything similar, given that her agent has the whole internet open.

It does. A sandbox in self-hosted Claude Managed Agents on Kubernetes runs startup checks, and it doesn't start if it can connect to an address that should be blocked. Two targets are tested under every `egress.mode`, including her `publicInternet` setting: the cluster's API Service and cloud metadata services.

The narrower modes test more. With `closed` or `gateway` in `cma-values.yaml`, the sandbox also tries internet addresses and a set of DNS addresses. A failed check shows up in the log of the sandbox's `worker` container as `refusing to start: this pod can still reach`, followed by the address.